# Trade-off memo: `parse()` or `create()` for Claude JSON outputs in Python

The Python SDK offers helpers that parse structured outputs for you, and it offers plain `client.messages.create()`. They differ at `schema_enforcement_failed`, the stop reason that models later than Claude 5.5 can return when a response misses its schema.

**With the helpers**, three outcomes need handling:

- Cut-short JSON makes `client.messages.parse()` raise `pydantic.ValidationError` (`AnthropicError` in TypeScript). A stream helper with an output format does the same, and a tool runner with an output format can. The error doesn't name the stop reason.
- With no `text` block in `content`, `parsed_output` is `None` (`null` in TypeScript), so check the stop reason before reading it.
- A stream helper's final message can end with a `tool_use` block whose `input` is incomplete.

**With `create()`**, you see the stop reason before any parsing happens:

```python
import json
import anthropic

client = anthropic.Anthropic()

response = client.messages.create(
    model="claude-opus-5-6",
    max_tokens=1024,
    messages=[{"role": "user", "content": "Extract the city: Ship it to Lyon."}],
    output_config={
        "format": {
            "type": "json_schema",
            "schema": {
                "type": "object",
                "properties": {"city": {"type": "string"}},
                "required": ["city"],
                "additionalProperties": False,
            },
        }
    },
)

if response.stop_reason == "end_turn":
    texts = [block.text for block in response.content if block.type == "text"]
    print(json.loads(texts[-1])["city"])
else:
    print(f"No usable output: {response.stop_reason}")
```

**Common to both.** The SDK doesn't retry at this stop reason. The request is valid and a resend can succeed, but your code must issue it, and server tools that might have run already can run again.

**Recommendation.** Pick `create()` when the handler or the logs need the stop reason. If you keep `parse()`, catch the error.